**Q: I'm new to Claude Code. Can it work with things outside my repo, like our database or other services we use?**

Yes. Claude Code connects to outside systems through the Model Context Protocol (MCP), an open source standard for integrating AI with tools. Through MCP, Claude Code can reach hundreds of external tools and data sources. The piece you connect is called an MCP server, and it gives Claude Code access to your tools, databases, and APIs. A remote server is added from the terminal with `claude mcp add`, for example:

```bash
claude mcp add --transport http notion https://mcp.notion.com/mcp
```

Make sure you trust a server before connecting it, because servers that fetch external content can expose you to prompt injection risk.